**Three mistakes the alts-brief skill rules out**

Anthropic's repository anthropics/claude-for-financial-advisors contains the alts-brief skill, a set of plain instructions that Claude follows to prepare an alternative-investments brief from iCapital, Addepar and CAIS. Several of its instructions target specific errors in data gathering.

**Mistake: inventing a tool name.** A name pattern like `mcp__icapital__*` looks plausible, but real connector tool names carry opaque, unpredictable prefixes. *Correction:* take the names from Claude's own tool list or from a `ToolSearch` by the platform's name, then hand those names to the read that pulls the platform's data.

**Mistake: trusting an empty registry answer.** According to the skill, `ListConnectors` can reply "No installed connectors found" while several connectors are live and working in the session. In some clients it returns no data at all and renders a user-facing card instead. *Correction:* treat an empty result as unknown and never as "nothing is connected". The registry can explain a gap but cannot establish one, and whether a platform is connected is what that platform's read returns.

**Mistake: blending platforms into one list.** When two or three platforms return data, an unlabeled merged list hides which system the advisor has to open to act on a row. It also discards information, because the platforms are not reconciled to each other. *Correction:* label every figure with the platform it came from, and never present one platform's figure as though another had supplied it. The skill treats this labeling as a defined route rather than a question for the advisor.